**Onboarding letter: owning the tool-streaming layer of a Claude-based editor**

Welcome aboard. You are taking over the Python code that streams long documents from Claude into a `make_file` tool. The tool sets `eager_input_streaming` to `true`, which enables fine-grained tool streaming on the Claude API: input fragments reach us as Claude writes them, with no server-side buffering or validation.

Keep two jobs apart in your head. One is reacting, which here means painting each fragment on screen when it lands. The other is assembling the complete input. The first never obliges you to do the second by hand, since an SDK accumulator helper can build the full input while your code handles the display.

Reach for manual assembly of the `partial_json` fragments in only two situations: you are working in an SDK without a helper, or you want full control over how the input is put together. If you go manual in the Anthropic Python SDK, end the `content_block_stop` handler like this, where `raw_input` is the concatenated string:

```python
try:
    parsed = json.loads(raw_input)
except json.JSONDecodeError:
    print(f"Invalid tool input: {raw_input}")
else:
    print(f"Tool input: {parsed}")
```

Anything that depends on valid arguments goes in `else`. The `except` branch has only the raw text to work with.

Expect that branch to run for either of two reasons. Unvalidated fragments can combine into malformed JSON, and a response can hit `max_tokens` partway through a parameter. The stop reason identifies the second case. When it shows `max_tokens`, decide between retrying with a larger limit and repairing what arrived.